**Q: My Claude voice assistant sends each sentence to ElevenLabs as soon as it's finished. It's fast, but it sounds choppy and unnatural. Did I pick a bad voice?**

The sentence-by-sentence method itself produces this effect. Sending Claude's streamed reply to ElevenLabs text-to-speech (TTS) one sentence at a time achieves excellent latency, but each sentence is synthesized independently. The TTS model has no context about what comes next, so it treats every sentence as a standalone utterance. Prosody, meaning rhythm, stress and intonation, doesn't flow smoothly between sentences, and the audio sounds disconnected. The Claude Cookbook's ElevenLabs voice assistant notebook calls this the disconnected audio problem. Its fix is the ElevenLabs WebSocket API, which accepts streaming text and maintains context across chunks.